The tool runner, the helper in Anthropic's SDKs that handles Claude's agentic loop and runs tools automatically, is available on Amazon Bedrock and on Amazon Bedrock (bedrock-runtime). On these two platforms it works with the Messages API, in beta, for all models. Managed Agents is not listed as a supported API for the tool runner on either Bedrock option. Claude Platform on AWS is listed separately and does include Managed Agents support, also in beta.